# Pull request description: switch the calendar toolset to an allowlist with deferred loading

## What changes

This PR edits the `mcp_toolset` that our Claude Messages API requests send for `google-calendar-mcp`, a remote Model Context Protocol server reached through the MCP connector (beta).

Until now the toolset was a denylist: it had no `default_config`, and `configs` marked unwanted tools `"enabled": false`. It becomes an allowlist, which reverses the starting point by disabling everything in `default_config` and enabling chosen tools in `configs`.

```json
{
  "type": "mcp_toolset",
  "mcp_server_name": "google-calendar-mcp",
  "default_config": {
    "enabled": false,
    "defer_loading": true
  },
  "configs": {
    "search_events": {
      "enabled": true,
      "defer_loading": false
    },
    "list_events": {
      "enabled": true
    }
  }
}
```

## Why

The agenda feature needs two calendar tools, so listing those two is shorter than listing the rest. Our requests also use the tool search tool, which searches across large tool sets. The `defer_loading` option is meant for that pairing: when it is `true`, a tool's description is not sent to the model initially. Its system default is `false`, which is why the new `default_config` sets it explicitly.

## Notes for reviewers

Each option is resolved separately. A tool's own `configs` value ranks highest, `default_config` comes next, and the system default applies only when neither sets the field. The outcome is as follows:

* `search_events` is enabled and overrides the deferral, so its description goes to the model from the start.
* `list_events` is enabled, and because its entry has no `defer_loading` key, it inherits `true` from `default_config`.
* Every remaining tool on the server is disabled.

The missing key under `list_events` is intentional.